**Stopping an unwanted tool call in Claude Code**

To keep Claude Code from running a particular tool call, such as one that writes to a database, attach a hook to the event that fires before tools execute and have it return a refusal as JSON:

```json
{"hookSpecificOutput": {"hookEventName": "PreToolUse", "permissionDecision": "deny", "permissionDecisionReason": "Database writes are not allowed"}}
```

Three keys do the work, all nested under `hookSpecificOutput`: one names the event, one states the verdict, and one records why. The event is `PreToolUse`, and the verdict key is `permissionDecision` with the value `"deny"`.